An automation engineer's script stops listening whenever her agent goes quiet. That worked until she gave the agent a tool of her own making. Now the script sometimes declares the job finished while the agent is only waiting for that tool's answer.

A Claude Managed Agents session emits `session.status_idle` any time it is waiting for input. This happens at the end of a turn, and it also happens when a custom tool call needs a response, the `requires_action` case. The event's `stop_reason.type` tells the two apart, and only `end_turn` is the signal to exit on idle. With `stream` opened by `client.beta.sessions.events.stream(session.id)` in the Anthropic Python SDK:

```python
for ev in stream:
    match ev.type:
        case "session.status_idle" if ev.stop_reason and ev.stop_reason.type == "end_turn":
            break
        case "session.status_terminated":
            break
```

The guard checks that `ev.stop_reason` exists before reading its `type`.